The thinking titles beta belongs to the Claude Messages API alone. It streams short lines about what Claude is working on, and it is switched on through `thinking.display` together with the `thinking-display-titles-2026-12-01` beta. Managed Agents doesn't offer it: an agent has no `thinking` field, which leaves no display setting to change to `"titles"`. Applications built on Managed Agents follow what an agent is doing through session events.